**`claude doctor` and npm global installs that can't auto-update**

`claude doctor`, Claude Code's diagnostic shell command, lists the available fixes when an npm global install of Claude Code can't auto-update because the npm global directory isn't writable:

```bash
claude doctor
```

Claude Code flags this permission problem with a notice at startup, which it shows one time.